# Glossary: terms met when giving Claude a tool

These terms apply to tool definitions on Claude Platform, for supported models such as `claude-opus-5-6`.

**`tools`.** The top-level Messages API request parameter in which client tools are specified. It accepts the three kinds of entry described next.

**User-defined tool.** A tool that the developer describes with a `name`, a `description` and an `input_schema`.

**Anthropic-schema client tool.** A tool such as bash or the text editor, which is declared by a date-versioned `type`. The fields accepted are specific to each tool.

**Client toolset.** One entry, carrying no `name`, that declares a fixed set of member tools. Computer use and browser use take this form.

**`input_examples`.** An optional array on a user-defined tool. Each element is an example input object, validated against the tool's schema, that shows Claude how to use the tool. It helps with complex inputs, nested objects or format-sensitive parameters, though a clear description has priority.

**Optional tool properties.** A single tool definition can also carry properties including `cache_control`, `strict`, `defer_loading` and `allowed_callers`. A client toolset splits them up: `cache_control` and `allowed_callers` sit on the entry, and `defer_loading` is set member by member.

**Tool use system prompt.** The special system prompt that the API builds when a call includes `tools`. It draws on the tool definitions, the tool configuration and any system prompt that the user supplied. The user's text is placed after the JSON Schema definitions and ahead of the tool configuration.

**`tool_result`.** The block in which a Messages API client sends back a tool's results.

**`agent.custom_tool_use`.** The Managed Agents event through which a call to a developer's own tool arrives. Such a tool is declared on the agent with `type` `"custom"`.